A bakery wholesaler's order agent now has a reorganized set of customer notes, and the owner would like to skim it before deciding whether the agent should work from it.

The notes came from a completed Claude Managed Agents dream (research preview on the Claude API), and its output is an ordinary memory store in the workspace. It can be reviewed in the Claude Console or through the Memory Stores API. If the owner approves, attach it to future sessions, in place of or alongside the input store. In Python, `output_store_id` is the ID from the dream's `outputs`:

```python
session = client.beta.sessions.create(
    agent=agent_id,
    environment_id=environment_id,
    resources=[
        {"type": "memory_store", "memory_store_id": output_store_id},
    ],
)
```

If the owner says no, delete or archive the output store. The original notes remain usable, because the dream itself never deletes or modifies its inputs.